Financial due diligence, in philanthropy, is the process of reviewing a nonprofit's finances before awarding it a grant. The Claude Enterprise case study on the Patrick J. McGovern Foundation says this step lacks standardization across the industry. Many organizations, it adds, rely on staff without specialized financial training to analyze complex documents that arrive in various formats, which leads to time-consuming manual work and potential errors.